**Q: Is there a dry-run way to find out how much of my project is incompatible with Claude Sonnet 5.6?**

Yes. Claude can inspect the project and report problems while changing nothing. Give it this command:

```text
/claude-api list what breaks moving to claude-sonnet-5-6. Don’t edit code.
```

The closing sentence tells Claude to leave your files alone, so the result is a list of what would break. Once you're ready for actual changes, a second command has Claude migrate the existing project:

```text
/claude-api migrate this project to claude-sonnet-5-6
```

Both commands name the target by its Claude API model ID, `claude-sonnet-5-6`. For an agent on Claude Managed Agents, follow the separate steps for moving an agent to a new model.